Marta runs several client projects from sibling folders on one server, and she wants the review agent for one project to stay inside that project's folder.

The Claude Cookbook scheduled repository reviewer, built on the Claude Agent SDK for Python, scopes its `Read` grant to the repository path:

```python
allowed_tools=[f"Read(/{repo}/**)", "Glob", "Grep"],
permission_mode="dontAsk",
```

Because `repo` is absolute, the rendered rule starts with a double slash, which is deliberate: a single leading slash would match nothing and every read would be denied. Under `dontAsk`, a mode that denies anything not pre-approved, a read outside the repository is denied as a tool error.

The `Glob` and `Grep` entries are different. They are bare grants that approve the whole tool. Marta also needs the recipe's `deny_reads_outside_repo` hook, a `PreToolUse` callback that inspects each `Read`, `Grep` and `Glob` call and denies paths outside the repository.